# Migration note: updating older Claude Code instructions that name `TodoWrite` or `SendFeedback`

Skills, hook matchers, and subagent tool lists refer to Claude Code tools by exact name. Two names in older material need different treatment, because one tool is disabled by default and the other is gone.

## `TodoWrite` is off by default

`TodoWrite` manages the session task checklist. Claude Code disables it by default in favor of four task-tracking tools:

| Tool | Job |
| :- | :- |
| `TaskCreate` | Creates a new task in the task list |
| `TaskGet` | Retrieves details for a specific task |
| `TaskList` | Lists all tasks with their current status |
| `TaskUpdate` | Updates status, dependencies, or details, or deletes tasks |

Deleting a task is a job for `TaskUpdate`, so a hook that watches for changed or deleted tasks should match that name.

The four tools are not in every session. Only certain models get them by default, and on other models you have to opt in.

If your setup still depends on the checklist tool, you can bring it back. In sessions that have the task-tracking tools, the following value re-enables `TodoWrite`:

```
CLAUDE_CODE_ENABLE_TASKS=0
```

## `SendFeedback` was removed

`SendFeedback` previously drafted feedback reports, which you then reviewed and sent. Claude Code removed the tool on December 7, 2026, so delete the name from tool lists and from any instruction that tells Claude to call it.